**Troubleshooting platform clients in the Anthropic C# SDK**

**`AnthropicAwsClient` can't be found after installing `Anthropic.Bedrock`.** These are two different offerings with separate NuGet packages. `AnthropicAwsClient` is the client for Claude Platform on AWS, lives in `Anthropic.Aws`, and is available in beta. `Anthropic.Bedrock` is for Amazon Bedrock.

**It's unclear which Bedrock client to construct.** Check the endpoint you are calling. `bedrock-runtime`, with the `InvokeModel` API, calls for `AnthropicBedrockClient`; give it `AnthropicBedrockCredentialsHelper.FromEnv()` or explicit credentials. `bedrock-mantle` calls for `AnthropicBedrockMantleClient`, whose `MantleAwsClientOptions` config object is optional.

**`AnthropicGoogleCloudClient` is missing from a project that references `Anthropic.Vertex`.** The Vertex package covers Claude Models on Google Cloud (Google managed). The Anthropic-managed variant uses `Anthropic.GoogleCloud`, which contains that client, currently in beta.

**You set a workspace variable for the wrong platform.** Each beta client has its own name for it:

- Claude Platform on AWS: `ANTHROPIC_AWS_WORKSPACE_ID`, or `WorkspaceId` set directly on the client.
- Claude Models on Google Cloud (Anthropic managed): `ANTHROPIC_GOOGLE_CLOUD_WORKSPACE_ID`, or `WorkspaceId` set on an optional `GoogleCloudClientOptions` value.

The property name is shared, but on AWS it belongs to the client and on Google Cloud it belongs to the options value.

**You need credentials for Microsoft Foundry.** Install `Anthropic.Foundry` and use `AnthropicFoundryClient`. Its environment-based option is `DefaultAnthropicFoundryCredentials.FromEnv()`, a different class from the Bedrock helper, and explicit credentials are accepted as well.